**Botify MCP: what the plugin offers**

Botify MCP is a plugin listed in the Claude marketplace on claude.com. Its tagline is "AI search visibility, from insight to action", and its stated purpose is to bring a user's GEO and SEO data from Botify into Claude. The description on its listing follows the two halves of the tagline: it first covers what a user can learn, then what a user can do about it.

On the insight side, the listing makes three claims. The first concerns brand citations. With AI Visibility, a Botify feature, users can see how ChatGPT, Gemini, Perplexity and Google AI Mode cite their brand. The second concerns reach: users can check which pages AI bots get to, drawing on their crawler, their log files and their Google Search Console data. The third concerns shopping agents. The listing says the plugin helps users get ready for such agents, and it gives Meta Muse, Grok Bot, ChatGPT Dots and Claude Duet as examples.

The action side has three parts as well. According to the listing, users draft page optimizations in Claude, deploy those optimizations from Botify, and automate recurring work with AI workflows. The wording assigns drafting and deployment to different places: the draft is written in Claude, while the deployment is made from Botify.